**Access to self-hosted Claude Managed Agents**

Self-hosted Claude Managed Agents is available on request, and the request goes to your Anthropic account team. A new request isn't the route for everyone, though. If you belong to a Claude Console organization that already has access, sign in to the Claude Console at https://platform.claude.com and switch to that organization.